Graphite tested leading AI models for code review using an evaluation framework of 500 pull requests. The set included synthetic and real-world examples with known bugs that even experienced engineers struggled to spot. According to Anthropic's Graphite case study, Graphite found that only Claude met its standards. Alyssa Baum, Lead AI Engineer at Graphite, said: "Claude was especially good at code understanding, which for code review is incredibly important."